Three attempts in a row end the same way for the developer of a karaoke-lyrics app: she clicks through a Google permission prompt, and the Claude Console says it can't connect and asks her to try again. She has been pressing **Continue** quickly without reading the page.

That prompt is the consent screen Google might show when someone opens the Claude Console for Claude Models on Google Cloud (Anthropic managed). Two things on it matter. First, she should pick the Google account that she uses in the Google Cloud console. Second, Google may display a checkbox labeled **See, create, edit, and delete your Anthropic-managed Claude Platform resources**. When that checkbox is there, she has to select it and only then click **Continue**. Leaving it unselected produces the failed connection and the request to retry.